**Trying out streaming in a shell before writing code**

No SDK program is needed to see a streamed response from the Claude Messages API, because the `ant` CLI can request one directly. Write the `ant messages create` command with a model ID, a token limit and a message, as for an ordinary request. The one addition that makes the reply stream is the `--stream` flag.

```bash
ant messages create --stream --model claude-opus-5-6 --max-tokens 1024 --message '{role: user, content: "Hello"}'
```